Signed credentials can enter Claude's context through a download report, because redirects often end at an address with such credentials in its query string. Applications running the browser use tool on the Claude API (`browser_toolset_20260801`) prevent this by removing unwanted query parameters first. The remote server supplies the address, so it also needs sanitizing both when it is reported and when it is used to build a filesystem path. The value in question is the `url` on download entries in a `browser_state` block's `state_changes`.